**True or false: sessions in Chat and Cowork unified**

Each statement concerns a chat that follows the session rule that the Claude Enterprise Analytics API introduced on November 20, 2026. The names `chat` and `sessions` refer to the objects in `chat_cowork_unified_metrics`, returned by List User Activity.

**"Uploading a file makes the chat a session."** False. Some upload types could move a chat into a Cowork cloud session (a sandbox where Claude runs code), and that move was the trigger under the previous rule. The new trigger was Claude successfully running a Bash command, creating a file or editing a file.

**"A session that started on Monday is still open on Tuesday."** False. A session ended with its UTC day. Only the previous rule carried session status into later days.

**"One chat's messages can be split between both objects on the same day."** True. Messages before the trigger counted in `chat`, and later ones counted in `sessions`. In most chats, `connectors_used_count` and `distinct_connectors_used_count` were divided in the same way.

**"A chat whose message counted in `sessions` is absent from `chat.distinct_conversation_count`."** False. The chat counted there on each day that it got any message, which is why the field could be higher.

**"Skill use on a day with no session is reported in `chat`."** False. Skill and plugin use counted in `sessions` regardless. Tool actions and file edits counted in `sessions` during the session, and artifact counts could move between the objects.

**"Every user's `sessions.distinct_session_count` went up."** False. It could be higher, or lower for some users. `message_count`, `action_count` and `file_edit_count` could also go either way.